**The holder's duty after a customer-held EFS resource is changed**

Data that is already stored keeps an end customer's key or bucket necessary to Anthropic even after the platform changes the settings. Whoever holds the resource has to leave it functional in Google Cloud. The obligation follows three kinds of change: replacement, removal and turning it off. It applies to Enterprise Frontier Safeguards (EFS) on Claude Models on Google Cloud (Google managed) when those changes are made through the data controls API, the beta API that sets keys and buckets on user profiles.